Before a database migration, a backend developer wants Claude to lay out its approach first. Some days he knows this when he opens the terminal; other days he decides mid-conversation.

Claude Code's plan mode, in which Claude researches and proposes changes before starting the work, has an entry for each case. To begin a session in it, he passes a flag:

```bash
claude --permission-mode plan
```

Inside a running session, he can press `Shift+Tab` to reach plan mode, or put `/plan` at the front of a single prompt, as in `/plan split the users table`.

Those two in-session routes carry a condition: they apply unless `/plan` opens a sidebar in his session. That can happen with Claude Code v2.1.346 or later, and there `/plan` leaves him in his current permission mode. The flag still starts plan mode.